**Going back to your subscription after a disabled key**

To make Claude Code use your subscription instead of an API key from a disabled organization, remove the key from the shell and start Claude Code again. Windows PowerShell uses:

```powershell
Remove-Item Env:ANTHROPIC_API_KEY
claude
```

The macOS and Linux equivalent is:

```bash
unset ANTHROPIC_API_KEY
claude
```

Check the active authentication method afterward with `/status`. These steps answer the message `Your ANTHROPIC_API_KEY belongs to a disabled organization · Unset the environment variable to use your subscription instead`.